**The `Linear-Signature` header**

`Linear-Signature` is the header to verify on a Linear webhook delivery. Its value is the HMAC-SHA256 of the raw request body, computed with the webhook's `secret` and written in hex. That `secret` is one of the input fields of `webhookCreate`, the GraphQL mutation that creates the webhook. The `linear-api` skill in Anthropic's claude-tag-plugins repository tells readers of its Linear reference to verify this header on deliveries.